**Q: Am I right that policy-diff wouldn't count something like "enhanced disclosure requirements" as a requirement when it breaks down a regulation?**

Correct. Step 1 of the policy-diff skill, in Anthropic's regulatory-legal plugin, tells Claude to be specific: "Enhanced disclosure requirements" is not a requirement, while "Must disclose X in Y format at Z point in the flow" is. Claude reads the regulatory change and lists each discrete new or changed requirement in a table with columns for number, requirement, effective date and citation:

```
| # | Requirement | Effective | Citation |
|---|---|---|---|
| 1 | [what it requires] | [date] | [section] |
```